**chatgpt-ads (OG Ads Manager)**

`chatgpt-ads` is the component of OG Ads Manager, a Claude marketplace plugin, that covers ChatGPT Ads (OpenAI Ads) with Opus Growth. The listing gives its scope as including connecting an ad account, campaigns, ad groups, context hints, bids, chat card ads, spend limits, conversion pixels and events, and insights. ChatGPT Ads is one of nine ad platforms that the plugin names.